A developer of a fitness-coaching app on Claude Managed Agents is designing interface states: a spinner, growing text, then the final plan. To write tests for them, the developer needs to know in which order the stream delivers its events.

With live previews switched on through `event_deltas[]=agent.message`, so that text arrives during generation, a normal turn has a fixed order:

```
session.status_running
span.model_request_start
event_start
event_delta   (repeated)
agent.message (buffered)
span.model_request_end
```

The app can show its spinner when the session starts running, open the text area on `event_start`, extend the text on each `event_delta`, and swap in the final plan on the buffered `agent.message`. That message comes before `span.model_request_end`, the event marking the end of model inference. The sequence holds for normal turns; on an errored or interrupted turn, the buffered message may never arrive.